**Focusing one review session while keeping a Code Reviewer output style**

A single review may need to prioritize OAuth 2.0 compliance, token storage security and session management, while the saved Code Reviewer persona stays as it is for later sessions. In the Claude Agent SDK for Python, leave that output style active (activated through `/config` or settings) and put the focus areas in `append` on the `claude_code` preset when calling `query()`:

```python
import asyncio

from claude_agent_sdk import query, ClaudeAgentOptions

messages = []


async def main():
    async for message in query(
        prompt="Review this authentication module",
        options=ClaudeAgentOptions(
            system_prompt={
                "type": "preset",
                "preset": "claude_code",
                "append": """
                For this review, prioritize:
                - OAuth 2.0 compliance
                - Token storage security
                - Session management
                """,
            }
        ),
    ):
        messages.append(message)


asyncio.run(main())
```